`query_model.get_latent_representation()` returns the latent representation of the query cells after scArches (single-cell architecture surgery) fine-tuning, with those cells embedded in the same space as the reference. The scvi-tools skill in Anthropic's bio-research plugin stores the result in `adata_query.obsm["X_scVI"]` and visualizes it with scanpy, imported as `sc`, by computing neighbors on that representation, running UMAP and plotting.

```python
adata_query.obsm["X_scVI"] = query_model.get_latent_representation()

sc.pp.neighbors(adata_query, use_rep="X_scVI")
sc.tl.umap(adata_query)
sc.pl.umap(adata_query, color=['cell_type', 'batch'])
```